Daniel wants to withdraw all of his agency's centrally published skills before a rebrand. He deleted the skills field from the response of his bootstrap endpoint, the service that configures the Claude for Microsoft 365 add-in on a third-party platform such as Amazon Bedrock. Account managers with open panes still see the old skills.

The add-in treats a missing key differently from an empty list. If a response has no `skills` key, the add-in keeps the skills that it already has. To remove every admin-provisioned skill, the endpoint must include the key and return an empty array:

```json
{
  "skills": []
}
```

Open panes read the array again at scheduled bootstrap calls and on certain user actions, such as opening a list of skills by typing `/` at the start of a word in the chat input.